**Listening before labelling TRES feedback**

When someone gives feedback on the TRES Finance plugin for Claude Code, the user's own description comes before any category. Claude is then instructed to pick a category, check it with the user and work out whether a particular skill or MCP tool is involved; feedback about the plugin as a whole is noted as general. That sequence makes up Step 2, Understand the Feedback, in the `tres-request-skill-update` skill.